**The guidance changed after the session started**

Your application opens a Claude Managed Agents session, and several turns later it looks up information that the agent should treat as system-level context. Or the limits the agent works under get revised, or it needs to speak as a different persona. All three cases call for updated system-level guidance in the middle of a session. In this beta product, the fitting tool is a `system.message` event, sent to an agent whose model supports mid-conversation system messages.